# Textbook passage: why a migration step in an Agent Skill leaves Claude no choices

Instructions in an Agent Skill (written in its `SKILL.md` file for Claude to follow) can be loose or tight. The amount of latitude is called the *degree of freedom*, and the author sets it by looking at two properties of the task: how easily it breaks and how much it varies.

A database migration sits at the tight end. Picture Claude as a robot crossing a narrow bridge with cliffs on both sides. Only one route is safe, so the Skill supplies guardrails and an exact command:

````markdown
## Database migration

Run exactly this script:

```bash
python scripts/migrate.py --verify --backup
```

Do not modify the command or add additional flags.
````

The instruction has two halves. The first names the command in full, and the second forbids editing it or appending flags. This is *low freedom*, the right setting when an operation is fragile and error-prone, when consistency is critical, or when steps have to happen in a fixed sequence. Its typical form is a specific script with few parameters or none.

The other two settings differ in both trigger and form. When a preferred pattern exists but some variation is acceptable, *medium freedom* applies, and the author writes pseudocode or a script with parameters. When several approaches are equally valid, *high freedom* applies, and text-based instructions are the form to use.